**What should an alert suppression rule match for Anthropic's KMS key checks?**

*Writing a rule so the expected denials from Anthropic's key checks stop paging us. Which CloudTrail fields identify them?*

Require three fields together. On Claude Platform and Claude Enterprise, each check of a customer-managed encryption key (CMEK) writes four expected access-denied errors to AWS CloudTrail, and you filter them out by matching all of these:

* `requestParameters.encryptionContext.associatedData`: `Y21lay12YWxpZGF0aW9u`
* `userIdentity.accountId`: `915198916910`
* `resources.ARN`: `arn:aws:kms:<REGION>:<AWS_ACCOUNT_ID>:key/<KEY_ID>`

Fill in the ARN placeholders with your key's region, AWS account ID and key ID. Don't shorten the rule to the `associatedData` value by itself. Any caller can set that value, so a one-field rule could also hide denials that came from someone other than Anthropic.